A scheduled run begins in a fresh session with no memory of previous runs, so it cannot assume it knows where yesterday's dashboard lives. To avoid guessing, the skill tries the saved URL from the Open work page's `## Dashboards` line with a `read`. Failing that, because the URL is missing or will not open, it runs `list` on the artifacts, looks for an exact match on the fixed title and saves the match back to the `## Dashboards` line. Creation comes last, when neither step finds anything. This order is the "Find it before creating it" rule in `shared/live-dashboard.md` of the Claude for Manufacturing plugin.